**Weather-tool example with thinking: which pieces get stored?**

*Claude thinks, calls my tool, and I send the result back with the prompt caching breakpoint on it, like this:*

```text
User: ["What's the weather in Paris?"],
Assistant: [thinking_block_1] + [tool_use block 1],
User: [tool_result_1, cache=True]
Response: [thinking_block_2] + [text block 2]
```

Four items go into that cache entry: the original user question, `thinking_block_1`, the `tool_use` block and `tool_result_1`. The first thinking block is included even though thinking blocks can't be marked with `cache_control` directly. The last line is excluded. A Claude API request caches the content you sent, not the response it produces, so `thinking_block_2` and the text block that Claude generates are not part of this entry.